Graders in a Claude eval can turn away answers that are plainly right, wave through answers that are plainly wrong, or be satisfied by a shortcut that never solves the task. An LLM auditor that reviews cases one at a time, working from a description of how the grader decides, has a separate flag for each failure. Rejected correct answers get `grader_too_strict`, accepted wrong answers get `grader_too_lenient`, and an exploitable shortcut gets `trivially_cheatable`.